Three hundred kilobytes of troubleshooting notes sit in one text file at an IT help-desk vendor, covering printers, VPN clients and laptop docks. The plan is to hand the whole file to a support agent on Claude Managed Agents as long-term reference and let the agent keep appending to it.

A memory store (beta), the feature that keeps text documents across sessions, is the right home, but the single file won't fit. Each individual memory is capped at 100 kB, which is about 25k tokens. A store holds at most 10,000 memories.

Memory should be structured as many small, focused files rather than a few large ones. Every memory has its own path, so the vendor can split by topic: `/printers.md`, `/vpn_clients.md`, `/laptop_docks.md` and so on. The design then has two numbers to watch, 100 kB per file and 10,000 files per store.